Some teams decide that their client-side window or keep-tail compaction stays as it is and do not adopt the Claude API's `compact-2026-09-04` beta. The cost is the thinking in the retained turns, which no longer verifies once the history before it has been cut. That loss should be measured, and the choice written down. Two mechanisms give up the thinking with the same result. The harness can remove it itself in a deterministic, recorded strip, timed so that it never lands mid tool round, or it can set `prefix_mismatch_behavior` to `drop_block` starting at the compaction.